Rosa manages the front office of a dental group and wants to hand Claude longer office tasks instead of working through them one chat message at a time. A colleague tells her she can do this either on her computer or remotely. Her group's Claude Enterprise organization has enabled HIPAA and accepted Anthropic's Business Associate Agreement (BAA).

The product is Cowork, and only one of those two options can be covered. Cowork in Claude Desktop is eligible under the BAA only with the HIPAA configuration applied. The Primary Owner applies that configuration to Claude Code (local mode) and Cowork (local mode) as a separate step from enabling HIPAA, and without it Cowork is not covered. Cowork in the cloud is not covered under the BAA at all. Rosa asks the Primary Owner whether the configuration is applied, then works in Claude Desktop.